**Q: Starting a C++ bot for the Zoom Video SDK on Linux. What goes at the top of the file?**

Three headers and one namespace macro. The complete Linux bot example in the partner-built Zoom plugin (anthropics/knowledge-work-plugins) includes `zoom_video_sdk_api.h`, `zoom_video_sdk_interface.h` and `zoom_video_sdk_delegate_interface.h`, followed by the macro `USING_ZOOM_VIDEO_SDK_NAMESPACE`, written on its own line without a semicolon. After that, the example defines its `BotDelegate` class, which derives from `IZoomVideoSDKDelegate` and receives the SDK's event callbacks, and then `main()`.

```cpp
#include "zoom_video_sdk_api.h"
#include "zoom_video_sdk_interface.h"
#include "zoom_video_sdk_delegate_interface.h"

USING_ZOOM_VIDEO_SDK_NAMESPACE
```